**Q: I'm new to Zoom's permissions. Which ones do I look at for reading and changing the account setting for our Cisco and Polycom rooms?**

Three classic OAuth scopes in Zoom's Conference Room Connector (CRC) group deal with the Cisco/Polycom room account setting, according to the scopes reference in the Zoom plugin's oauth skill (anthropics/knowledge-work-plugins):

- `crc_account:read:admin` is associated with Get Cisco/Polycom Room Account Setting.
- `crc_account:write:admin` is associated with Update Cisco/Polycom Room Account Setting.
- `crc_account:master` is associated with both Get and Update, and it applies to all sub accounts. Its description is "View and manage all sub account's Cisco/Polycom room account setting".

Each of the two `admin` scopes lists one API, so `crc_account:master` is the only one of the three that lists both.